The output format of the analysis agent template in `system-prompt-design.md`, a reference in Anthropic's plugin-dev toolkit for Claude Code, is a report with five headings. A Summary of 2-3 sentences comes first, issues follow in order of severity, and Recommendations close it. Every critical issue gives its location, a description and a recommendation.

```markdown
## Summary
[2-3 sentence overview]

## Critical Issues
- [file:line] - [Issue description] - [Recommendation]

## Major Issues
[...]

## Minor Issues
[...]

## Recommendations
[...]
```